# How to list a Docker/OCI image in the MCP Registry

These steps describe a containerized Model Context Protocol (MCP) server in the MCP Registry, which is currently in preview.

**1. Host the image on a supported registry.** The MCP Registry currently accepts Docker Hub (`docker.io`), GitHub Container Registry (`ghcr.io`), Quay.io (`quay.io`), Google Artifact Registry (any `*.pkg.dev` domain), Azure Container Registry (`*.azurecr.io`) and Microsoft Container Registry (`mcr.microsoft.com`).

**2. Add the ownership annotation.** The registry proves ownership of an image by looking for an annotation called `io.modelcontextprotocol.server.name`. A Dockerfile can set it like this:

```dockerfile
LABEL io.modelcontextprotocol.server.name="io.github.username/kubernetes-manager-mcp"
```

**3. Describe the image in `server.json`.** Add an entry to the `packages` array with `"registryType": "oci"`:

```json
{
  "$schema": "https://static.modelcontextprotocol.io/schemas/2025-12-11/server.schema.json",
  "name": "io.github.username/kubernetes-manager-mcp",
  "title": "Kubernetes Manager",
  "description": "Deploy and manage Kubernetes resources",
  "version": "1.0.0",
  "packages": [
    {
      "registryType": "oci",
      "identifier": "docker.io/yourusername/kubernetes-manager-mcp:1.0.0",
      "transport": {
        "type": "stdio"
      }
    }
  ]
}
```

**4. Check the identifier.** It follows the pattern `registry/namespace/repository:tag`. Here the registry is `docker.io`, the namespace is `yourusername`, the repository is `kubernetes-manager-mcp` and the tag is `1.0.0`. A digest may be given in place of an ordinary tag.

**5. Compare the two names.** The annotation's value from step 2 must be the same as the top-level `name` in `server.json`. In this example both read `io.github.username/kubernetes-manager-mcp`. The image reference in `identifier` is a separate value and is not what the annotation is matched against.